**Q: I'm muting a single host through the Datadog API. The end time is in milliseconds, right?**

No, it is in Unix seconds. The Datadog API reference in the `datadog-api` skill of Anthropic's claude-tag-plugins repository lists `POST /api/v1/host/{name}/mute` for muting a host, with `{name}` replaced by the host's name. The JSON body has this shape:

```
{"end":<unix_s>,"message":"..."}
```

Here `<unix_s>` stands for a Unix timestamp in seconds, which matches the general pattern that Datadog's v1 endpoints want seconds. Because the request has a body, send the `Content-Type: application/json` header with it. To reverse the action, call `POST /api/v1/host/{name}/unmute` for the same host.